The `anthropic` gem, the Anthropic SDK for Ruby, lists four range-pinned runtime dependencies in its gemspec, and `dependency-versions.yml` exercises them across versions. Optional integrations are handled separately. `aws-sdk-bedrockruntime`/`aws-sdk-core`, `googleauth` and `mcp` are required lazily, inside the helper that needs them. If one of these gems is missing, the result is a `RuntimeError` or `LoadError` whose message names the gem to install.